A backend developer named Tomás is writing a setup script. It has to make a new container for credentials and then print all the containers that exist, so he can confirm that the step worked. In the Claude API's beta Vaults API, that container is called a vault, and both jobs use one path, `/v1/vaults`.

The HTTP method decides what happens. Sending POST creates a vault, and sending GET lists vaults.

```
POST /v1/vaults    Create a Vault
GET  /v1/vaults    List Vaults
```

Neither call has a `vault_id` in its path. Tomás's script therefore sends `POST /v1/vaults` first and `GET /v1/vaults` second, changing only the method between the two requests.